**Surely a renewed attestation gets its own OCSF activity code, separate from a changed one?**

It does not. For the Compliance API Security posture activity `org_security_control_attestation_updated`, the Open Cybersecurity Schema Framework (OCSF) 1.6.0 mapping sends both `changed` and `renewed` to `activity_id` `3` (Update), and so to `type_uid` `300403`. Since that number cannot tell the two apart, the mapping also copies `action` unchanged to `unmapped.action`. A renewal carries these values:

```json
{ "activity_id": 3, "type_uid": 300403, "unmapped": { "action": "renewed" } }
```

To count renewals separately from changes, filter on `unmapped.action`.